**Q: Can a hook see the effort level? Python Agent SDK.**

Yes, through the `effort` field. It is defined on `BaseHookInput`, the base type whose fields all hook inputs in `claude-agent-sdk` share, and it reports the effort level at the moment the hook runs. The value is not a bare string. Its type is `HookEffort`, and it looks like `{"level": "high"}`, so comparing the field directly to `"high"` won't match.

The field is also optional (`NotRequired`), so check that it exists before reading the level:

```python
def is_high_effort(hook_input):
    effort = hook_input.get("effort")
    return effort is not None and effort.get("level") == "high"
```

When the key is missing, this helper returns `False` instead of raising a `KeyError`.